`report.html` is the report produced by the claude-api skill's eval hill-climbing workflow, which improves a Claude app through repeated eval rounds. In its full version, the handling of attachments (input or output artifact files referenced by a `ref` path) depends on file size. Files under about 2 MB are inlined into `report.html` itself. Larger files stay as download links, which keeps the report from ballooning in size. The lite report inlines no artifacts and only links each trace file.